`harness-tech-design` is the skill for stage 2, technical design, in Harness Loop by Thinh Le, a plugin in the Claude marketplace. The listing says to use it before implementing any change that adds or alters an interface, a data shape, stored state, a dependency, or behaviour across more than one area. It comes ahead of the write stage in the five-stage loop.